**Go, Claude SDK: `client.Messages.New` or `client.Beta.Messages.New` for schema-constrained JSON?**

It depends on how you supply the schema for structured outputs, the Claude API feature that makes a response follow a JSON schema.

- **A Go struct as the schema:** this is in beta in the Go SDK, so call `client.Beta.Messages.New` and set `anthropic.BetaJSONOutputFormatParam{Schema: &contact}`, where `contact` is a variable of your struct type. The SDK builds the schema and unmarshals the reply into it.
- **A raw JSON schema:** pass one of these when you want the stable `client.Messages.New`.

The beta label applies to passing a struct in Go. Structured outputs itself is stable on the Claude API.